Picking `claude-opus-5-6` for an agent in Claude Managed Agents (beta) means wrapping the model ID in a configuration object when working in C#. The agent's standing instructions go in `System`, and its tools go in the `Tools` list of the same `client.Beta.Agents.Create` request. The wrapper type for the model is `BetaManagedAgentsModelConfigParams`. In this example, `toolset` is an existing agent toolset object.

```csharp
var agent = await client.Beta.Agents.Create(new()
{
    Name = "Script Reviewer",
    Model = new BetaManagedAgentsModelConfigParams { ID = "claude-opus-5-6" },
    System = "You review scripts and suggest fixes.",
    Tools = [toolset],
});
```